Phases 2a and 2b of the agent build order in `prompts/BUILD_PLAN_TEMPLATE.md` split backend work in two for the coding agent of the archived anthropics/riv2025-long-horizon-coding-agent-demo repository. Phase 2a writes the CDK infrastructure definitions plus stub (placeholder) Lambda handlers, then commits and pushes. Phase 2b waits for the CI/CD pipeline's deployment before implementing the full handlers.

```
Phase 2a: CDK infrastructure + stub Lambda handlers → commit & push
Phase 2b: Wait for CI/CD deployment, then implement full handlers
```